**Only the Macs have trouble with the routing script**

A design agency serves its PAC (proxy auto-configuration) script from `http://pac.example.com/proxy.pac`. On its Macs, chatting in Claude Desktop on 3P (third-party) works, but `pip` commands that Claude runs in tasks ignore the script.

The sandboxed shell, where those commands execute, needs its own copy of the script, and macOS refuses that download from a plain `http://` address like this one. The app and the agent (the Claude Code engine) are still proxied as the script directs, while the shell gets no copy.

macOS accepts plain `http://` only when the host is one of these:

- a name with no dot in it
- a `.local` name
- a loopback address
- a private-network IPv4 address such as `10.0.0.5`

`pac.example.com` is none of them. The agency's administrator should serve the script over `https://` and update the address in the OS proxy settings.